"Where do I create it, and when is it safe to read?" asks a new hire on a stargazing app. Claude streams a guide to tonight's sky, and the team wants the whole reply as one object afterward.

In the Anthropic Java SDK, `MessageAccumulator` rebuilds a `Message` from stream events, and using it takes three steps in order. The static `MessageAccumulator.create()` comes before the stream is opened. Each `RawMessageStreamEvent` then goes to `accumulate(event)`. Once the stream has finished, `message()` returns the result.

```java
MessageAccumulator accumulator = MessageAccumulator.create();      // 1

try (StreamResponse<RawMessageStreamEvent> streamResponse =
         client.messages().createStreaming(params)) {
    streamResponse.stream()
        .forEach(event -> accumulator.accumulate(event));          // 2
}

Message skyGuide = accumulator.message();                          // 3
```

If the app needs a `BetaMessage` object, the matching helper is `BetaMessageAccumulator`, which is used in the same manner.